**The `frame-ancestors` CSP on the MCP Inspector's Apps sandbox**

A `frame-ancestors` Content Security Policy (CSP) gates the sandbox in which the MCP Inspector web client renders MCP Apps, the tools that carry UI. This policy limits which addresses are suitable for opening the Inspector, because a bracketed IPv6 literal is not a valid CSP host-source. Browse the Inspector at `localhost`, at `127.0.0.1`, at a hostname, or at a LAN IPv4 address. A bare `http://[::1]:...` address should not be used.